When Meta results slide as frequency climbs, an advertiser may want to know why, which ads are tired and what creative to brief next. The PaidSync plugin in the Claude marketplace has a skill for these questions and for creative fatigue in general. It begins with the fatigue flag and rankings that Meta itself provides. That skill is `creative-fatigue-scan`.